Claude Academy's AI Capabilities and Limitations course separates what lasts from what moves as models change. The shape of the four properties of AI that it teaches stays stable and remains useful. The exact boundaries are different: they keep shifting as models improve. For that reason the course tells learners to keep testing the edges, since the lines will not stay where they were.